**Which request types count as blocked calls**

Blocked calls are the Claude API requests that fail, starting the week of December 14, 2026, when code in an Anthropic-hosted Claude Code cloud session with **None** or **Limited** network access uses another organization's credential, such as a Claude Console API key. They include Messages, Files, and Managed Agents requests, along with scheduled task triggers. The set grows on January 13, 2027 UTC, when Admin, Analytics, and Compliance API requests become blocked calls too.